# Zoom Probe SDK Names That Drift, Side by Side

Some identifiers in the Zoom Probe SDK appear under two names. The partner-built Zoom plugin in Anthropic's knowledge-work-plugins GitHub repository calls this naming drift and lists it among the compatibility risks in its Probe SDK versioning reference.

| Where the drift occurs | One name | The other name |
|---|---|---|
| Renderer option | `type` | `rendererType` |
| Report object field | `basicInfo` | `basicInfoEntries` |
| Report object field | `supportedFeatures` | `featureEntries` |

The renderer option differs across docs and examples, according to the plugin's reference. The other two rows are field names on the report object. No form is marked as the correct one for a given release.

Several items in the same reference's safe upgrade checklist bear on these names. The checklist opens by having the developer pin and record the current and target version of `@zoom/probesdk`. Next comes a three-way comparison of the get-started docs, the API reference and the behavior of the sample repo.

Validation follows on both sides of the table. For rendering, the checklist asks that all renderer targets be validated in the developer's browser matrix, the set of browsers tested against. For diagnostics, two paths need validating: a run that reaches full completion and a run that takes the early stop path. For reports, the items to validate are the report schema adapter and the downstream consumers.